**Approving or denying MCP tools in the Agent SDK**

Connecting a Model Context Protocol (MCP) server to a Claude Agent SDK agent raises a permissions question about the tools that it provides. To deny an MCP tool, use `disallowedTools`. To approve an MCP tool in advance, list it in the opposite option, as this TypeScript line does for every tool of a server called `servername`:

```typescript
allowedTools: ["mcp__servername__*"]
```

The option that pre-approves is `allowedTools`.